The Bluefish plugin for Claude, according to its Claude marketplace listing, explains movement in three measures of a brand: visibility, favorability and accuracy. Users can see why those measures moved, which sources drove the change and where competitors are gaining. The listing says this view comes from Bluefish data delivered directly in Claude.